`name` is an optional body parameter, a string or null, of the beta Update a Memory Store endpoint for Claude Managed Agents on Amazon Bedrock (`POST /anthropic/v1/memory_stores/{memory_store_id}`). It sets the new name of the memory store, which is a named container for agent memories. The value must be 1 to 255 characters long and must not contain control characters.

```json
{"name": "User Preferences"}
```